**Events in my Zoom Meeting SDK Windows app seem to behave at random, and I can't find a pattern. Any idea what usually causes that?**

Look at how your listeners are attached and removed. The fast decision tree in the Meeting SDK Windows preflight runbook, part of the partner-built Zoom plugin for Claude, maps random event behavior to two causes: listeners attached multiple times, or listeners detached too early. Other steps of the same runbook give you reference points for the review. Event handlers are registered in the first lifecycle step, when the SDK is initialized, and listeners and subscriptions are removed during component or app teardown. The runbook also says to keep handlers idempotent to avoid duplicate actions.